**Set up once, then read first and write last**

One session prepares the files, and every session after it reads them on opening and records its results before closing. In the first session no substantive work happens until the memory files exist. Before any session ends, the progress log, a file that tracks finished and upcoming work, is brought up to date with completed and remaining items. That rhythm of initializer session, subsequent sessions and end-of-session update is the multisession software development pattern for Claude's memory tool, the client-side tool for files that persist between conversations.